**Zoom share capture: resolution and frame rate**

Share capture in the Zoom Meeting SDK, meaning raw frames from a participant's screen share, has neither a fixed size nor a steady rate, according to the Zoom plugin's Windows guide in anthropics/knowledge-work-plugins. Its resolution can change dynamically, for example when a window is resized. Its frame rate varies with the content and is typically lower than video. Video capture differs on both counts, with a fixed camera resolution and a consistent 30fps.